**Q: I'm new to this. Events from Claude Code reach my dashboard quickly, but metrics lag by about a minute. Did I break something?**

That matches the defaults. Claude Code exports the two OpenTelemetry signals on separate schedules, both set in milliseconds. `OTEL_METRIC_EXPORT_INTERVAL` controls metrics and defaults to 60000, which is one minute. `OTEL_LOGS_EXPORT_INTERVAL` controls logs and defaults to 5000, which is five seconds.

While debugging, you can shorten the intervals:

```bash
export OTEL_METRIC_EXPORT_INTERVAL=5000
export OTEL_LOGS_EXPORT_INTERVAL=1000
```

Reset them for production use. Watch the spelling as well: the first name has the singular `METRIC`, and the second has the plural `LOGS`.